HTTP status 400 is the result of trying to update an archived memory store in Claude Managed Agents on Amazon Bedrock. Memory stores hold agent memories under a name, and the beta update call selects one by an ID that begins with `memstore_`. That ID goes in the URL, as the last segment of `POST /anthropic/v1/memory_stores/{memory_store_id}`. The path parameter that carries it is named `memory_store_id`.